An online shop that needs thousands of product descriptions and can wait for them has a way to cut its Claude bill in half. Submitting the requests together for asynchronous processing brings every part of the usage down to 50 percent of the standard API price. To estimate the total, look up the chosen model's separate input and output rates, each given per million tokens (MTok); Claude Sonnet 5.6 shows $1 and $5. The feature that offers this discount is the Message Batches API.